The cookie linking a browser to its `state`, `nonce` and PKCE code verifier has one requirement in Sign in with Claude (Claude Platform, beta): it must come along when `auth.claude.com` redirects the user back. For that reason it needs `SameSite=Lax`. Nothing forces it to be the app's main session cookie. A separate cookie for the sign-in works, leaving the main one at `Strict`.